Moving a Claude Opus 4.6 workload from the Claude API to Amazon Bedrock means changing the model ID. The short form `claude-opus-4-6` belongs to the other platforms, while Bedrock offers the model through the InvokeModel and Converse APIs on its `bedrock-runtime` endpoint, under a Bedrock-style name. For Claude Opus 4.6 that name is:

```
global.anthropic.claude-opus-4-6-v1
```